**Q: Where exactly does `content_mode` go? Anthropic SDK for Python, OpenTelemetry spans, and I want content captured.**

It sits one level down, under a `traces` key in the `open_telemetry` dict that you pass when creating the client. The entry that requests content recording is `"traces": {"content_mode": "content"}`.

```python
from anthropic import Anthropic
from opentelemetry.sdk.trace import TracerProvider
from opentelemetry.sdk.trace.export import ConsoleSpanExporter, SimpleSpanProcessor

provider = TracerProvider()
provider.add_span_processor(SimpleSpanProcessor(ConsoleSpanExporter()))

client = Anthropic(
    open_telemetry={"tracer_provider": provider, "traces": {"content_mode": "content"}}
)
```

That dict does two jobs. The top-level `tracer_provider` key picks the specific OpenTelemetry provider this client uses, and the nested `traces` entry asks the Anthropic Python SDK to record content in its spans.